A legal-template startup turned on caching for its long prompts, and a developer wants to see how many input tokens now come from the cache. A single token total can't show that.

Rows from `GET /v1/organizations/analytics/usage`, part of the Usage and Cost Analytics API (beta), separate the token types. Each row has `starting_at`, `ending_at`, a `group` object and a `usage` object like this one:

```json
{
  "uncached_input_tokens": 1284500,
  "cache_creation": {
    "ephemeral_1h_input_tokens": 0,
    "ephemeral_5m_input_tokens": 215300
  },
  "cache_read_input_tokens": 3200000,
  "output_tokens": 891000,
  "total_tokens": 5590800,
  "server_tool_use": {
    "web_search_requests": 12
  },
  "requests": 4210
}
```

Comparing `cache_read_input_tokens` with `uncached_input_tokens` answers the question. The `group` object lists dimensions such as `model`, `workspace_id`, `api_key_id`, `service_tier`, `actor`, `agent_id` and `session_id`. Any dimension that the request didn't group by is `null`, so the developer's parsing code should expect nulls there.